**Q: Which skills ship with Adspirer Social Ads?**

The Adspirer Social Ads plugin for Claude includes six skills, all aimed at Meta and TikTok advertising:

- `adspirer-paid-social` plans and coordinates the advertising.
- `adspirer-social-ad-creative` writes and refreshes ad creative.
- `adspirer-social-ads-optimization` finds wasted spend and improves budget pacing.
- `adspirer-social-ads-performance` analyzes campaign performance read-only.
- `adspirer-social-ads-tools` discovers and calls the advertising tools.
- `adspirer-social-campaign-launch` plans and creates campaigns.

Alongside those six skills, Adspirer's plugin also has four slash commands and one agent.